A bike-share operator wants a dispatcher's sign-off before its Claude agent takes a bike out of service. The developer's workaround was an `approved` property in the function's inputs, which the agent fills in itself.

Claude Managed Agents has a field for this. A custom tool, meaning one that the operator's application executes, takes its own `permission_policy`. It sits beside `input_schema`, not inside it, and has three options: `always_allow`, `always_ask` and `auto`. With no policy set, the tool gets `always_allow`, the default. Where a person must approve, `always_ask` is the fit:

```json
{
  "type": "custom",
  "name": "retire_bike",
  "description": "Remove a bike from the rentable fleet.",
  "input_schema": {
    "type": "object",
    "properties": { "bike_id": { "type": "string" } },
    "required": ["bike_id"]
  },
  "permission_policy": { "type": "always_ask" }
}
```

The application must read `evaluated_permission` on each `agent.custom_tool_use` event and run only allowed or approved calls.